**`privileged` reach from Markdown alone**

`privileged`, a `reach` value in the Claude Enterprise Plugins API, can come purely from Markdown in a non-`remote` plugin version. One trigger is `allowed-tools` frontmatter, which pre-approves tools, in any Markdown file. It is ignored when empty or when it lists nothing beyond `AskUserQuestion`, `TodoWrite` and `ToolSearch`. The other trigger is shell-command syntax below the frontmatter of a skill or command, including text that an argument or plugin option can turn into a command. Claude Code can run that command before sending the text to Claude, wherever the member's session runs, which can be the member's own computer.